**From drafted instructions to model-ready messages in MCP**

Getting tested instructions from a server author to an AI model over the Model Context Protocol (MCP) starts with drafting text that fits what the server does and evaluating it. The author next registers it in the Python server under `@mcp.prompt`. From then on, a client may ask for it whenever needed, and whatever arguments the client sends reach the prompt function as keyword arguments. The function answers with formatted messages for the model. Together these stages make up the MCP prompt workflow.